An IT technician at a school district is preparing a laptop for a colleague who wants to run the tests in the Text-to-SQL cookbook from Anthropic's claude-cookbooks repository. He needs to know what software has to be on the machine first.

Those tests use Promptfoo, and Promptfoo needs node.js and npm installed on the system. The cookbook's evaluation README points to an installation guide at https://docs.npmjs.com/downloading-and-installing-node-js-and-npm.

Promptfoo itself can be obtained in two ways: it can be installed with npm, or it can be run directly with npx. The Text-to-SQL evaluation guide takes the second route, so its commands start with `npx promptfoo@latest`, as in:

```
npx promptfoo@latest view
```